A small engineering team has just agreed in its channel on how to fix a date-parsing bug. Usually the thread ends with "someone should open a PR," and the fix waits until a developer finds time to switch tools.

Claude Tag's connections close that gap. A connection links a channel to a tool the team already uses, such as GitHub, and lets Claude move straight from the discussion to the work. With the right tool connected, Lena tags `@Claude` in the thread and asks it to open the pull request for the agreed fix.

Other teams use the same pattern when the right tools are connected to their channels. Claude can pull an account from the CRM before a sales call, run the warehouse query that answers a question in a data thread, or draft the reply on a support ticket.